The `/portfolio-status` skill in Anthropic's litigation-legal plugin has three anomaly rules that compare dates in the matter log with today:

- Overdue deadline: `next_deadline < today` and `status != closed`
- Stale: `last_updated < today - 30d` and `status != closed`
- Stale reserve: `materiality == reserved` and `last_updated < today - 60d`

A stale reserve is flagged because, according to the skill, reserve recalibration is likely overdue at that point.